**`a hook changed this call's input after auto mode reviewed it`**

The text `a hook changed this call's input after auto mode reviewed it` appears in a Claude Code denial when a hook or mod altered an action's input after the server had reviewed it. In auto mode with server-side classifier review, Claude Code can deny such an action with no verdict. The denial carries this wording in interactive terminal and VS Code sessions on a direct connection to the Anthropic API.